An enablement lead at a software vendor wants sales reps to build their own skills for Claude and pass them to a teammate or their regional team. Only her own team should be able to push one to the whole company.

Claude Enterprise custom roles split this into four capabilities:

- Create skills: create or upload custom skills.
- Share skills and plugins with org members: share with specific people in the organization.
- Share skills and plugins with groups: share with a group in the organization.
- Share skills with the full organization: share skills with everyone at once.

The sales role gets the first three, and the enablement role gets all four. Reps must have their role set to "Custom," and any other custom role granting full-organization sharing would give it to them.